A Model Context Protocol (MCP) tool call that requires access to an outside service gets sent twice in the 2026-07-28 specification's non-normative third-party authorization example. The second `tools/call` follows the user's authorization and retry; it carries the `ElicitResults` and the `requestState` (encoded details of the original request and user), after which the server looks up the user-bound token and calls the third-party API. The first `tools/call` is answered with that `requestState` and an `elicitation/create` request (`mode: "url"`, `url: "https://mcp.example.com/connect?..."`), both delivered inside an `InputRequiredResult`.